**Q: A teammate says Claude for Government suddenly started refusing her requests. How can I tell whether she hit a cap, and when she'll be able to work again?**

Check her card on the **Users** page in the organization admin portal. Every Claude for Government seat tier sets two spend limits for each user: a **5-hour** limit and a **7-day** limit. Reaching either one is enough to cause further requests to be refused until that limit resets, so she can be blocked by the 7-day limit even with room left in the 5-hour one.

The **Usage** bars on her card show how much of each limit is currently used. Hover over the bars to see when each limit resets.